# How to Call the Six Tunnel Endpoints in the Claude Platform's Tunnels API

These steps cover the endpoints of the Tunnels API that act on tunnels themselves. In each path, `{tunnel_id}` is a placeholder for the identifier of a single tunnel.

1. **Add the beta header to every request.** The Tunnels API is in research preview and requires the header below. It may also change without a deprecation period.

```
anthropic-beta: mcp-tunnels-2026-06-22
```

2. **Create a tunnel.** Send a POST to the base path. This endpoint is named Create Tunnel.

```
POST /v1/tunnels
```

3. **See which tunnels exist.** List Tunnels uses the same path as creation, with GET in place of POST.

```
GET /v1/tunnels
```

4. **Look up one tunnel.** Get Tunnel appends the tunnel's identifier to the base path.

```
GET /v1/tunnels/{tunnel_id}
```

5. **Reveal or rotate the tunnel's token.** Two endpoints deal with tunnel tokens, and both take POST. The first line below is Reveal Tunnel Token, and the second is Rotate Tunnel Token.

```
POST /v1/tunnels/{tunnel_id}/reveal_token
POST /v1/tunnels/{tunnel_id}/rotate_token
```

6. **Archive the tunnel.** Archive Tunnel is a POST to the `archive` path beneath the tunnel's identifier.

```
POST /v1/tunnels/{tunnel_id}/archive
```

Across these six endpoints, only Get Tunnel and List Tunnels use GET. Creating, archiving, revealing a token and rotating a token are all POST requests, and each one needs `anthropic-beta: mcp-tunnels-2026-06-22` just as the two GET requests do.